A greenhouse controller written in Go lets Claude open vents in a numbered zone. Its developer can see items arriving in the response but needs to tell plain text apart from a request to act, and then read the zone number.

In the Anthropic Go SDK, each item in `resp.Content` is a `ContentBlockUnion`, a flattened struct covering several block kinds. A type switch on `block.AsAny().(type)` yields the actual variant. When the variant is an `anthropic.ToolUseBlock`, which is Claude's call to a tool, `variant.JSON.Input.Raw()` returns the tool input as a raw JSON string that can be handed to `json.Unmarshal`.

```go
for _, block := range resp.Content {
    switch variant := block.AsAny().(type) {
    case anthropic.ToolUseBlock:
        var in struct {
            Zone int `json:"zone"`
        }
        if err := json.Unmarshal([]byte(variant.JSON.Input.Raw()), &in); err != nil {
            log.Fatal(err)
        }
    }
}
```

Note that `block.Input` is a `json.RawMessage`, not the parsed value.